Logic built around file expiry in a Go program belongs on the header-free Claude Files API: `client.Files` in Claude API Go SDK 1.65.0 or newer, where the metadata field `ExpiresAt` reports when a file expires. Requests left over from the beta behave differently, returning the expiry time only for files that had one set. What triggers that behavior is the old beta header `files-api-2025-04-14`, so leave it off these requests.